`client.beta.sessions.retrieve` shows the state of a Claude Managed Agents session (beta header `managed-agents-2026-04-01`) that paused with the stop reason `budget_reached`. The returned object carries `status`, which is `idle`, plus `usage.list_cost`, `budget.max_list_cost`, `usage.input_tokens`, `usage.output_tokens` and `usage.active_seconds`. Cost amounts are integer strings in cents, and the cost fields need `anthropic>=0.121.0` in Python. A Claude Cookbook run showed $0.12 spent against a $0.10 cap, since the request that crosses the cap finishes before the pause.

```python
BETAS = ["managed-agents-2026-04-01"]
paused = client.beta.sessions.retrieve(session.id, betas=BETAS)
print(paused.status, paused.usage.list_cost.amount, paused.budget.max_list_cost.amount)
```